A small inventory agent is the project Anthropic chose to demonstrate thinking and tool use working together on Claude Platform. Thinking, Claude's work on a problem before it replies, helps most when an answer depends on steps, and agent work is one such case along with math, coding and analysis. A developer who wants hands-on practice with the combination can build this inventory agent by following the example named "Build an agent that thinks across tool calls". Thinking adds no facts that Claude lacks.